**How to move from automatic to manual prompt caching in three edits (Claude API, TypeScript)**

Start from the recommended setup, automatic caching, in which a `cache_control` parameter at the top level of the request caches whichever cacheable block comes last. The system prompt needs no special shape:

```typescript
import Anthropic from "@anthropic-ai/sdk";

const client = new Anthropic();

const before = await client.messages.create({
  model: "claude-opus-5-6",
  max_tokens: 16000,
  cache_control: { type: "ephemeral" },
  system: "You are an expert on this large document...",
  messages: [{ role: "user", content: "Summarize the key points" }],
});
```

Leave it alone unless you need fine-grained control over what gets cached. When you do, switch to manual cache control, which means placing `cache_control` on specific content blocks:

1. **Reshape `system`.** A plain string has nowhere to carry a marker, so turn it into an array of text blocks, each written as `{ type: "text", text: "..." }`.
2. **Move the marker.** Take `cache_control: { type: "ephemeral" }` off the top level and add it to the block you want cached.
3. **Choose the lifetime.** Time-to-live (TTL) is how long a cache entry lasts. For one hour, extend the block's marker with `ttl: "1h"`; without that field the TTL is 5 minutes.

After all three edits:

```typescript
const after = await client.messages.create({
  model: "claude-opus-5-6",
  max_tokens: 16000,
  system: [
    {
      type: "text",
      text: "You are an expert on this large document...",
      cache_control: { type: "ephemeral", ttl: "1h" },
    },
  ],
  messages: [{ role: "user", content: "Summarize the key points" }],
});
```

The third edit is optional. A manually marked block with only `{ type: "ephemeral" }` is a complete configuration.